**AI Governance Compared Across Three Tiers**

In "Zero Trust for AI agents," Anthropic describes governance policies as determining when and how an organization uses AI, a role distinct from that of technical controls, which enforce security. The guide notes that incidents are where many organizations discover that their existing policies give inadequate guidance for agentic systems. It sets out a governance capability for each of its three tiers.

| | Foundation | Enterprise | Advanced |
|---|---|---|---|
| Capability | Documented acceptable use and incident response policies | Formal governance framework with stakeholder oversight | Continuous policy enforcement with automated compliance checking |
| Main mechanism | Written definitions of acceptable AI use cases and prohibited activities | A cross-functional AI governance committee | Policy checks integrated into deployment pipelines |
| Deployment decisions | Documentation of who approves agent deployments | Approval processes for new agent deployments | Audit trails of governance decisions |

Each tier also carries items that the table leaves out. Foundation calls for incident response procedures that address agent compromise, and for addressing Shadow AI, which is employee use of LLMs without IT approval. Enterprise specifies that the committee include security, legal, compliance and business stakeholders, and it adds risk assessment procedures specific to agentic systems along with regular policy reviews. Advanced adds automated detection of policy violations, metrics for policy compliance and effectiveness, and policy updates based on what incidents have taught.

Because every tier in the guide builds on the previous one, an organization that advances strengthens its existing controls and does not replace them.